Existing members can be deprovisioned from a Claude or Claude Console organization if an admin switches to Just-in-time (JIT) or SCIM directory sync and saves before those members are assigned to the Anthropic application in the Identity Provider (IdP). A preview in the admin console, where it is available, lists the pending changes and the number of members to be removed, and an unexpectedly high number is a reason to cancel. The safe order is to confirm every IdP assignment first and only then click "Save changes."